**Reply to a colleague: "Should I resubmit my batch?"**

You asked whether to resubmit the product-description batch you sent to the Message Batches API before our AWS KMS became unreachable. Our Claude Platform workspace uses a customer-managed key (CMEK), meaning Anthropic encrypts our data with a key we hold in that service. We have it through Enterprise Frontier Safeguards, which is in beta.

There is no need to retry those requests by hand. While the key management service can't be reached, the Message Batches API retries on our behalf. That help has an end point: it lasts until the key is available again or the batch expires, so a long outage can outlast the batch.

You also wondered why no alert reached you. Anthropic notifies no one about an unreachable key management service, and requests can keep working for up to an hour before they begin to fail, so the start of an outage is easy to miss.

As for our data, everything already stored stays unchanged. Once the key has stopped working, Anthropic can't decrypt what it protects until the service is reachable again. Any records Anthropic can't encrypt during the outage aren't kept. The job on our side is to restore access to AWS KMS.

Please don't carry this advice over to a different incident. Retrying, whether we do it for Messages API calls or the Message Batches API does it for us, belongs to the unreachable-service case. Had someone revoked or disabled the key, the requests that failed during that time wouldn't be retried.